The log line puzzled the developer of a crossword publisher's clue-checking tool: an exception whose HTTP status was 200. Her handler had no branch for a failure that looked like success, so it shut down.

With Claude Managed Agents, an error event that arrives inside an open event stream reaches Python code as an `APIError` with status 200. The reference custom tool loop (beta namespace, Python 3.11+, `anthropic` 2.19.0+) does not regard it as fatal. Around its streaming code it has this handler:

```python
except APIError as error:
    status = getattr(error, "status_code", None) or 500
    if 400 <= status < 500 and status not in (408, 409, 429):
        raise
    print(f"Stream failed, reconnecting: {error}")
```

Only statuses from 400 to 499, apart from 408, 409 and 429, are raised. A 200 falls outside that range, so the loop prints the message, sleeps one second, reopens `sessions.events.stream(session.id)` and rebuilds its state from the session's history.